`mongodb-natural-language-querying` is a skill in the MongoDB (Self-Managed MCP) plugin, listed in the Claude marketplace. It takes natural language and generates read-only MongoDB queries (`find`) or aggregation pipelines. To do this, it draws on two kinds of context from the collection: the collection's schema and sample documents.